**Q: We run a parent Zoom account with several subaccounts under it. Is there a classic scope meant for their call logs?**

A: There is: `phone_call_log:master`. The classic OAuth scopes reference in the Zoom plugin's oauth skill (`anthropics/knowledge-work-plugins`) describes it as "View and manage all subaccounts' call logs." It combines reading and deleting in one scope. The retrieval APIs are Get user's call logs, Get account's call logs and Get call log details. The deletion APIs are Delete a user's call log and Delete a user's call history. That makes five associated APIs in total. Get call element and Get call history detail, which appear under the call log read scopes, are not on the `phone_call_log:master` list.